# Delegating routine replies after an Outlook inbox sort

Messages that call for little more than a brief acknowledgment can be handed to Claude in two steps. Claude first proposes an action for each one, then writes the replies when told to; "Draft replies for everything you can handle" is a prompt that gives that go-ahead. The add-in never sends mail, so the user reviews and sends each draft. These messages form the "items Claude can handle" group of inbox triage in Claude for Outlook, offered to Pro, Max, Team, and Enterprise users and over third-party platforms, with the Free plan excluded.